Lucia is automating intake at a translation agency, where clients fax in documents through Zoom Phone. Her code first reads the details of a fax record and then fetches the document itself. Going by the names, she guessed that a scope called `fax_log` would cover the record details.

The mapping runs differently. In the granular OAuth scopes reference of the Zoom plugin for Claude, a scope is the permission string attached to an endpoint, and `fax_log` belongs to the download.

"Download fax file" uses one of these:

```
phone:read:fax_log
phone:read:fax_log:admin
phone:read:fax_log:master
```

"Get fax log details" uses `list_fax_log` instead:

```
phone:read:list_fax_log:admin
phone:read:list_fax_log:master
```

Since her workflow calls both endpoints, Lucia needs a scope from each list, for example `phone:read:fax_log:admin` for the file and `phone:read:list_fax_log:admin` for the details.